**Q: I manage a team that uses Claude, and I've always assumed the main thing stopping people from reviewing its answers is that they're short on time. Does Anthropic's research back that up?**

It points to something else. "Anthropic Education Report: How people check Claude's work" names lack of domain expertise as the biggest barrier to checking Claude's work. Domain expertise means knowledge of the subject area that the work belongs to.

The report is based on 129 Claude Academy participants, who were asked what discernment, one of the four Ds of the AI Fluency framework, looks like in their work with Claude. It also found that checking usually means verifying the work against something external. You can read it in Claude Academy's "Collaborating with AI" collection.